**Giving Claude both a diagnosis and a next step**

After a failed tool call, Claude needs to know the cause of the failure and the action that should follow. Suppose Claude tries to book a meeting room using 612 as the ID and no such ID exists. A useful reply reads: "No room has the ID 612. Call find_available_rooms to look up the room's ID." The first sentence names the problem, and the second points to the tool that lists room names and IDs. This pairing of problem and next step belongs in every error message that an MCP (Model Context Protocol) tool sends.